**Q: New to Claude Platform here. I'm about to hard-code the context size and output cap for Claude Fable 5.2 in my config. Can my app look these up in code?**

Yes. The Models API lets you query a model's limits and capabilities programmatically, and that covers Claude Fable 5.2, whose Claude API model ID is `claude-fable-5-2`. Your application can ask the Models API what the model supports and skip keeping those values by hand.

For reference, Claude Fable 5.2 has a context window of 1M tokens and a maximum output of 128K tokens on the synchronous Messages API. It accepts text and images as input and produces text.